Letting Claude think and getting to read about that thinking are separate choices in a streamed Claude Messages API request. Claude 4.7 and later models, along with Claude Mythos Preview, leave the reasoning text out unless the request asks for it. A developer who wants adaptive thinking plus a readable summary needs one key for each: `"type": "adaptive"` picks the thinking mode, and `"display": "summarized"` brings back the summary. Both keys go into the `thinking` parameter, written in the Python SDK as follows:

```python
thinking={"type": "adaptive", "display": "summarized"}
```